`/client-comms-log`, in the legal-clinic plugin of Anthropic's anthropics/claude-for-legal repository, offers two ways to look back at a case's communications log. `--read` prints the most recent N entries, 5 by default, and is useful when picking up a case mid-semester or before a client call. `--summary` writes one paragraph covering the most recent contact, total entries, common medium, open action items on the student side and any unanswered communications. That paragraph feeds `/semester-handoff` and `/status`.